Tokens do not map one-to-one onto words. As the smallest individual units of a language model, they come in several sizes: one token can correspond to a full word, another to a subword (part of a word), another to a character, and in the case of Unicode a token can even correspond to a byte. For Claude, the number of characters that a token represents depends on the model and the language.